Someone who has a recipe or a meal idea and wants the groceries delivered can look in the Claude marketplace for a plugin built for that job. One listing there says its plugin converts meal ideas and recipes into delivered groceries, and that it also locates stores nearby and checks product availability. Those three capabilities are what the marketplace page claims for Instacart, a plugin that can be added to Claude.